**Q: Our Claude apps gateway sits behind an internal AWS load balancer, yet Claude Code's `/login` says `Gateway hosts must be on your organization's private network; <host> resolves to the public (or unrecognized) address <ip>`. Isn't one private address enough?**

No. Claude Code checks each address the hostname resolves to, and all of them must be private. Dual-stack names often trip this, and AWS internal dual-stack load balancers return AAAA addresses in a public range. Make the name resolve only to private addresses on developer machines by dropping the public-range record or serving a separate internal-only DNS name. If the address is public space that your organization owns and uses internally, declare that block in the `gatewayInternalNetworks` managed setting instead.